**Splitting a codebase-wide change in Claude Code**

Some changes reach across an entire codebase and can be divided into pieces that do not depend on one another. Claude Code has a command that does this division for you and gives every piece a separate worktree to run in, so the work proceeds in parallel. That command is `/batch`, and like any Claude Code command it must be typed at the start of your message.